**How do I know a public key for Anthropic's Access Transparency log is genuine? I only have the API's word for it.**

Compare it with Anthropic's Published key fingerprints table. For the transparency log (in beta, read through the Compliance API), the verifier key set supplies the public keys used to verify checkpoint signatures, but it is untrusted input like any other response.

Base64-decode each key's `public_key` and take the SHA-256 of those bytes. That value, computed by you, is the fingerprint. Keep a key only when both conditions hold: you support its algorithm, and its fingerprint appears in the table. Record each kept key's dates from the table as well, since the signature check depends on which keys were signing on a given date.